**Q: I'm building on Google Cloud and want a structured way to learn Claude. Does Anthropic have a course for that, and what's in it?**

Claude Academy has one, titled "Claude with Google Cloud's Vertex AI". It is organized into eight modules, listed in this order:

1. Accessing Claude with the API
2. Prompt evaluation
3. Prompt engineering techniques
4. Tool use with Claude
5. Retrieval Augmented Generation
6. Features of Claude
7. Model Context Protocol
8. Agents and workflows

A final assessment follows the eighth module. The outline therefore starts with basic API access and finishes with agents and workflows, with evaluation, prompting, tools, retrieval, Claude features and the Model Context Protocol (MCP) in between.